Retry rules for the Claude API's Message Batches API depend on each result's outcome. An `"expired"` request gets resubmitted. An `"errored"` request needs a look at its error type: `"invalid_request_error"` means the request must be fixed first, while any other type is a server error and safe to retry. The Anthropic Python SDK nests the error object two levels deep, at `result.result.error.error`.

```python
for result in client.messages.batches.results(message_batch.id):
    if result.result.type == "errored":
        api_error = result.result.error.error
        if api_error.type == "invalid_request_error":
            print(f"[{result.custom_id}] Validation error - fix request and retry")
        else:
            print(f"[{result.custom_id}] Server error - safe to retry")
    elif result.result.type == "expired":
        print(f"[{result.custom_id}] Expired - resubmit")
```